A cache probe, the scratch script that tests Claude API prompt caching by sending a request twice, places two requirements on that request. First, the two sends are byte-identical, with nothing regenerated or reworded between them. Second, the request is representative of the project's real traffic. A short toy prompt is a poor stand-in, partly because the minimum cacheable prefix is set per model and a short prompt may not cache at all.